"Anthropic managed" and "Google managed" are the qualifiers that tell apart the two versions of Claude Models on Google Cloud, and they decide whose retirement calendar applies. Claude Models on Google Cloud (Anthropic managed) is an Anthropic-operated platform, so the dates on Anthropic's model deprecations page hold for it. Claude Models on Google Cloud (Google managed) is partner-operated and sets its own retirement schedule. A model's lifecycle status and dates can therefore differ there, and its own model table is the place to check.